A developer of a language-learning site wants a smoke test that greets Claude on every push, and she wonders which secret to put in the Python file. With Workload Identity Federation (WIF) in GitHub Actions, the script needs no credentials in code. WIF exchanges GitHub's identity token for a short-lived Anthropic access token, and the Python SDK takes its federation settings from the job environment. After `pip install anthropic`, the script is:

```python
import anthropic

client = anthropic.Anthropic()

message = client.messages.create(
    model="claude-opus-5-6",
    max_tokens=1024,
    messages=[{"role": "user", "content": "Hello, Claude"}],
)
print(next(block.text for block in message.content if block.type == "text"))
```

The client reads `ANTHROPIC_FEDERATION_RULE_ID`, `ANTHROPIC_ORGANIZATION_ID`, `ANTHROPIC_SERVICE_ACCOUNT_ID`, `ANTHROPIC_WORKSPACE_ID` and `ANTHROPIC_IDENTITY_TOKEN_FILE` from the environment. An earlier workflow step must write GitHub's OIDC token to the file that the last variable names.